Claude for Foundation Models, the beta Swift package for Claude on Apple platforms, is installed by listing it in `Package.swift`:

```swift
dependencies: [
  .package(url: "https://github.com/anthropics/ClaudeForFoundationModels.git", from: "0.1.0")
]
```

Xcode offers an alternative: choose File > Add Package Dependencies… and enter the repository URL. Afterward, add `ClaudeForFoundationModels` to your target's dependencies and import it next to Apple's framework:

```swift
import FoundationModels
import ClaudeForFoundationModels
```